**We turned off web search in our organization's claude.ai admin settings. That covers Claude in Slack too, right?**

It doesn't. The web search capability setting in your organization's claude.ai admin settings governs claude.ai chat. Claude Tag sessions fall outside it, and that is true both for Slack channels and for direct messages with `@Claude`. Changing the setting in either direction won't alter what a Claude Tag session does. It also isn't the place to look when Claude reports that it can't reach a host from a channel. In an Anthropic-hosted environment, that calls for an environment that allows the host or, for requests through Agent Proxy (the sandbox's network boundary), a domain entry.